**Q: I assumed MCP 2026-07-28 was a minor revision that nobody had touched before launch day. Is that fair?**

That differs from Anthropic's account on both points. In its July 28, 2026 announcement, Anthropic called MCP 2026-07-28 "one of the most significant spec releases to date" for the Model Context Protocol (MCP), the protocol for connecting AI agents to applications. It pointed to three changes: a stateless core, standardized extensions and auth hardening. The spec was also in use before its release. Anthropic said that companies across the ecosystem had been building on the new spec alongside the MCP community since beta.